**Q: My Claude Max plan comes with monthly API credits. When I go over my limit in Claude Code, those cover the overage, don't they?**

They don't. Two different things have "credits" in the name. Monthly API credits are included with Max and Ultra plans. Usage credits are a balance you purchase so that you can keep working at standard API rates after your paid plan's included limits are used up. The two are separate, and monthly API credits don't apply to usage credits in Claude, Claude Code, or Claude Cowork. To continue past your Max plan's limit in Claude Code, enable usage credits in Settings > Usage and buy a balance.